`tags` on a Claude Compliance API local session (a Claude Code or Cowork session on a user's machine, in an eligible Claude Enterprise organization) contains the tags sent with the session's latest retained Claude API call. A tag change therefore shows up only after the session makes its next call. The Compliance API's Activity Feed doesn't record tag changes on local sessions. To keep your copy current, poll the local session list with the `updated_at.gte` filter and overlap consecutive windows.